A product manager for a wildlife-photography community asks the team's developer to justify a sprint item: why spend time linking their Claude API assistant to tools hosted by other companies? Members like its editing tips, but several have asked it to work with outside services they already use.

The developer's answer is that remote MCP servers widen what is possible for two groups at once. These servers, deployed by various companies, make services and tools available remotely through the MCP protocol. The developer gains more capabilities to build with, and the members, as end users, gain more capabilities in the product. On Claude Platform the link is made with the Anthropic MCP connector API. The sprint item should include time to review each server's security practices and terms, since only trusted servers should be connected.